A developer on an e-learning platform has an agent generate quizzes for a whole course. The job starts normally, then an error event arrives and the job ends with `program_error`. The job is a workflow run in Claude Managed Agents (beta): the server executes a workflow, a program that the agent wrote to run many agents and combine what they return.

Workflows have rules as well as limits. When the server finds after the start that a workflow breaks a rule other than a limit, the client gets a `workflow_run.error`, and the run can then end with `program_error`. A successful start therefore doesn't prove that the workflow is valid. The developer should handle `workflow_run.error` for runs already under way. Going over one of the server's unlisted limits after the start differs: that run can end with `unknown_error`.